**Set limit** and **Adjust limit** are the Claude Console buttons that cap a workspace's monthly spending. Find them on the Spend limits page (`platform.claude.com/spending/spend-limits`) next to **Monthly spend limit**, after selecting the workspace in the dropdown under **Workspace limits**. An organization that Anthropic bills directly has a further option: **Add notification** or **Edit**, next to **Email notifications**, arranges an email alert for when spending reaches an amount it chooses.